After a report shows which claude.ai projects cost the most, a Claude Enterprise admin might decide that every member should have a limit on spending. The beta reports by project and project tag in the Usage and Cost Analytics API are the wrong place for that step, because their purpose is to break down usage and cost. Setting a limit per member belongs to the Spend Limits API.